# Setting and clearing a session tag (TypeScript Agent SDK)

Labeling a session and later removing that label are handled by one function in the TypeScript Agent SDK. To set the label, supply the session's UUID along with a tag string. To remove it, supply the same UUID with `null` in place of the string. That function is `tagSession()`, exported by `@anthropic-ai/claude-agent-sdk`; it returns `Promise<void>`, and its third parameter, `options`, can be left out.

```typescript
import { listSessions, tagSession } from "@anthropic-ai/claude-agent-sdk";

const [latest] = await listSessions({ limit: 1 });

if (latest) {
  await tagSession(latest.sessionId, "needs-review"); // set
  await tagSession(latest.sessionId, null);           // clear
}
```